**Claude's connectors** is a tab under **Claude's access** on the Claude Tag admin page, `claude.ai/admin-settings/claude-tag`. Claude Tag is Claude working in Slack channels on Team and Enterprise plans. The tab lists each service Claude connects to, the credentials for that service, and where Claude may use each one. Clicking **Add** on the tab connects a new tool. The tab also leads to the **GitHub** page, where more repositories are granted to Claude.